Devon maintains developer tooling at an e-commerce company and already packages the team's integrations as Claude Code plugins. The trouble is that engineers keep hand-editing their home and project config files to add tool connections, and Devon ends up debugging setups he has never seen.

The plugin servers only pattern for MCP servers matches his goal. He configures `strictPluginOnlyCustomization` with `mcp` in its list. After that, users can't add MCP servers through `~/.claude.json` or through a project's `.mcp.json`, while servers from plugins still load.

One kind of plugin is an exception that Devon should check before rolling out: skills-directory plugins stop loading as plugins under this setting. Only servers from other plugins keep loading. Deploying `managed-mcp.json` would not suit him, because that file also stops users from using the servers in plugins.